An auction house has Claude Opus 5.5 look up past hammer prices on public sale archives. Its developer compares two test calls with the same prompt, and the one that lets Claude drive a browser reports thousands more input tokens before any page has loaded.

The difference is the definition overhead of the browser use tool, which lets Claude navigate and act on webpages in a browser that the application runs. This single entry in a Messages API request's `tools` array brings in the default member tools:

```json
{"type": "browser_toolset_20260801"}
```

With those defaults, a request grows by about 6,600 input tokens, spent on the member tool definitions and the tool use system prompt. On Claude Opus 5.5 the figure is about 6,610, as on every supported model except one. Claude Sonnet 5 is the exception, at about 6,670.